A product designer joining a startup uses an abbreviation her team invented last week. She wonders what Claude, running Anthropic's productivity plugin, is supposed to do when it meets a word it may never have seen.

The plugin's memory-management skill defines a lookup flow with three steps. It tells Claude to check the `CLAUDE.md` hot cache first, the short file of common people, terms and projects. If the term isn't there, Claude is to search `memory/glossary.md`, the full glossary of everyone and everything. If it is still not found, the skill has Claude ask the user: "What does X mean? I'll remember it."

In the skill's example, "ask todd about the PSR for phoenix" resolves entirely at step one. The designer's new abbreviation, if it is in neither file, would reach step three, where she explains it.